Leila runs a small cell biology lab and keeps hearing colleagues talk about using AI for analysis and writing. She has tried a chatbot twice and closed it both times. She wants something organized that she can finish over a couple of evenings, not a pile of scattered tips.

Claude Academy offers a course that fits: AI Fluency for Scientists, currently in beta. It is a structured program that teaches scientists to approach their work in an AI-fluent way. The course has 40 lessons and takes about 3 hours in total, so two or three sittings would cover it.

Leila should know one thing before she starts. The course awards no completion badge, so it won't produce a credential to add to her profile.